An enterprise architect at a manufacturer would rather not maintain another load balancer and certificate just so engineers can sign in to Claude Code. She asks whether the URL that Cloud Run assigns could be used as it is.

Claude apps gateway can run that way: keep `--ingress=internal` on the deployment and leave `listen.public_url` in `gateway.yaml` as the `*.run.app` URL. The catch is that `/login` runs a private-network check, and `*.run.app` resolves to a public address by default. For it to resolve privately, her network team must already operate three things:

- a Private Service Connect endpoint for Google APIs
- a Cloud DNS private zone resolving `*.run.app` to that endpoint
- on-premises routing to the endpoint

Cloud Run doesn't provision these. Without them, the other topology in the Google Cloud worked example (not a supported production deployment) is an internal Application Load Balancer.